**Build-only submodules in a repository that is also a plugin**

A repository that serves as both a project and a Claude Code plugin often carries git submodules needed only for building the project. Claude Code v2.1.295 or later skips them during the marketplace clone, as long as nothing in the plugin points into any submodule and Claude Code is able to tell which submodules hold plugin files. Under those conditions zero submodules are fetched for the plugin. The rule belongs to root-level plugins, whose marketplace entry reads `"source": "./"`.